An integrations engineer is exposing her company's existing REST service to AI applications. Its `GET /users` endpoint returns a plain list, and she has been writing glue code that reshapes each response into an object before passing it along.

SEP-2106, a Model Context Protocol (MCP) proposal created on 2026-01-06 and now Final, names this friction as a reason for allowing array tool outputs. Many production APIs return arrays directly. The GitHub Events API returns arrays of event objects, the AccuWeather Search API returns arrays of location matches, and a standard `GET /users` returns `[{...}, {...}]`. Forced wrapper objects make such APIs harder to integrate with MCP.

She can describe the list with an array `outputSchema` and put it unchanged into `structuredContent`, the tool result's structured field. Her server MUST also emit the serialized JSON in a `TextContent` block, because older clients may reject non-object values.